`openssl verify -no-CApath -no-CAstore -CAfile ca.crt` checks that a new certificate authority (CA) you supplied signed the stored server certificate of a Claude Enterprise MCP tunnel. Run it from the directory holding the new `ca.crt`.

```bash
# Helm
kubectl -n mcp-tunnel get secret mcp-tunnel -o jsonpath='{.data.tls\.crt}' | base64 -d |
  openssl verify -no-CApath -no-CAstore -CAfile ca.crt

# Docker Compose
sudo cat /path/to/mcp-tunnel/data/tls.crt | openssl verify -no-CApath -no-CAstore -CAfile ca.crt
```

Here `/path/to/mcp-tunnel` is the deployment directory. If the check doesn't print `OK`, revoke nothing. Correct any setup error and repeat the issuing step, but don't overwrite the old Secret name in your records.